**Decision Guide: Which Provision Covers a Given Disclosure?**

Section 10.1.3, Confidentiality and Privacy, of the FDA clinical protocol template in Anthropic's clinical-trial-protocol skill (anthropics/healthcare repository) treats several kinds of disclosure differently. Its example text needs customization for each trial.

**Is an oversight party asking to inspect records?** Under the example text, inspection of the documents and records that the investigator must maintain, including medical and pharmacy records, is open to the study monitor, other authorized representatives of the sponsor, and representatives of the Institutional Review Board (IRB), regulatory agencies or the pharmaceutical company supplying study product.

**Is the recipient an unauthorized third party?** The sample wording releases no information about the study or its data without the sponsor's prior written approval. Genetic tests and testing of biological samples fall under this confidentiality, as does clinical information.

**Is the release planned by the study itself?** The template suggests discussing it in the protocol: the circumstances for sharing data or samples with other researchers, any situations in which personally identifiable information goes to third parties, and plans to publish family pedigrees together with measures to minimize the chance of identifying specific families.

**Could an authority compel disclosure?** For some studies, the template says, a Certificate of Confidentiality (CoC) may be necessary. It protects researchers and research institutions from being forced to give identifying information on study participants to any federal, state or local authority. In the example paragraph, used if applicable, the National Institutes of Health (NIH) issues the certificate, and the investigator and others with access to research records can refuse to disclose identifying information on research participation in any civil, criminal, administrative, legislative or other proceeding at any of those levels. The paragraph credits such certificates with helping achieve research objectives and promoting participation in studies.